An operator at a solar-panel installer watches the quoting tool's maintenance runs live and would like the chance to say yes or no when the assistant stops to ask before acting. The Java developer looks for a built-in way to allow those pauses. Claude Managed Agents provides the `auto` permission policy, under which a tool call can pause for approval. It requires version 2.63.0 or later of the Java SDK, so the `anthropic-java` dependency is worth checking first. The policy is set as the default of the agent toolset, using the beta classes:

```java
var toolset = BetaManagedAgentsAgentToolset20260401Params.builder()
    .defaultConfig(BetaManagedAgentsAgentToolsetDefaultConfigParams.builder()
        .permissionPolicy(BetaManagedAgentsAutoPolicy.builder().build())
        .build())
    .build();
```

The toolset then goes to `AgentCreateParams.builder().addTool(toolset)`. The application's event-streaming loop answers each pause. For unattended runs it answers `deny`, and it must never reply `allow` to every paused call.